**Q: New here. What's a "session" in Claude Managed Agents, and how does it get my code and the tools my task needs?**

A session is one individual run, and your back end creates it. Each session points to an environment, which is a sandbox you configured with the right packages and network controls. Your code can come along too, since a GitHub repository can be mounted into the session's container. Take a Kanban board where dragging an "optimize website performance" ticket into the "in progress" column starts the work. The back end creates a session, the session points to an environment with Lighthouse and Puppeteer pre-installed, and the GitHub repo is mounted, so Claude has both the codebase and the tools.